**Keeping the wait tool after a TypeScript program goes beta**

Suppose a TypeScript agent defers slow tool results with Claude's async tools and then needs a beta feature, which brings `client.beta.messages.create` and that feature's beta header. Async tools required neither before. The wait tool entry and `status: "running"` carry over as written, since the SDK's beta types cover both. Apart from the call, just the annotations differ:

```typescript
const tools: Anthropic.Beta.BetaToolUnion[] = [
  { type: "wait_20261101", name: "wait", max_wait_seconds: 600 },
];
```

Messages become `Anthropic.Beta.BetaMessageParam`, tool results become `Anthropic.Beta.BetaToolResultBlockParam`, and content blocks become `Anthropic.Beta.BetaContentBlock`.